**Q: Does Claude's web fetch tool have anything built in for page clutter, or does all the boilerplate land in my context and on my bill?**

It has a feature for this, called dynamic filtering. In the Claude API's web fetch tool, dynamic filtering keeps boilerplate from fetched web pages out of the context. Whatever stays out of the context isn't carried as input tokens, so this is the lever to reach for when fetched pages are a noticeable part of your input spend.

As with other input-trimming changes, judge the result by cost per completed task rather than by token count alone. Run your eval to confirm that answers built on fetched pages hold their quality.